**Sending Claude an image without downloading or encoding it**

When a picture has a web address, a Claude Messages API request can simply name that address. Your code skips the download step and the base64 encoding step, so it has no `data` value to fill in, and the block shown here includes no `media_type` either. The source type for this approach is `url`, used in an image content block like this JSON:

```json
{"type": "image", "source": {"type": "url", "url": "https://platform.claude.com/docs/images/vision-example.jpg"}}
```